Filing, not drafting, is the consequential act for a brief, so that is where a check on non-lawyers belongs. Before filing, whoever set it in motion, Claude looks up the user's Role under `## Who's using this` in `~/.claude/plugins/config/claude-for-legal/litigation-legal/CLAUDE.md`. A Role of Non-lawyer prompts the question "Have you reviewed this with an attorney?" Only an explicit yes lets the draft be treated as ready to file. This gate is part of the brief-section-drafter skill in Anthropic's claude-for-legal litigation-legal plugin.